# How to Resolve Scope and Role Errors in the Zoom REST API

Scopes are the named permissions on an access token, for example `meeting:write` or the account-level `meeting:write:admin`. The steps below come from `common-errors.md` in the partner-built Zoom plugin of Anthropic's knowledge-work-plugins repository.

**Step 1: Rule out an input mistake.** Read the Zoom error code in the response body. Code `124` with HTTP 400 means a parameter has the wrong type or value and should be validated against the API docs. Code `1001` with HTTP 404 means the user does not exist, because the userId is invalid or the `me` keyword was used wrongly. Neither entry lists scopes in its solution.

**Step 2: If the code is `4700` with HTTP 401, add scopes.** The body looks like this:

```json
{
  "code": 4700,
  "message": "Invalid access token, does not contain scopes."
}
```

Open the app on Zoom Marketplace, add the scopes that are required, such as `meeting:write:admin`, and then request a new access token that carries the updated scopes.

**Step 3: If the code is `3001` with HTTP 403, read the message.** This step applies to the following wording:

```json
{
  "code": 3001,
  "message": "This user is not allowed to access this resource."
}
```

Verify that the user holds an appropriate role, namely Admin or Owner. Check whether the endpoint requires admin-level scopes. Use an account-level scope, for example `meeting:write:admin` instead of `meeting:write`.

**Step 4: If the code is `3000` with HTTP 404, check both the ID and the scopes.** This code stands for "Cannot access webinar info". Either the webinar does not exist or the caller has no access to it, so the reference says to check the webinarId as well as the scopes.